**Update Compliance Settings (Claude API)**

Update Compliance Settings is an endpoint of the Claude API, called as `POST /v1/organizations/compliance_settings`. It changes the Compliance Settings of an organization, which is how the Compliance API is switched on or off. The request body carries a `state` parameter with the desired state, either `enabled` or `disabled`. A request to disable can be refused with HTTP 400 when the organization has a feature that requires the Compliance API.